A chip-design consultancy executes agent tasks on its own servers. A small daemon there must pick up a job, confirm receipt, signal that it is still alive, halt the job when needed and send back the outcome. On Claude Platform on AWS this daemon is a self-hosted sandbox worker, and the jobs are environment work items. One IAM action, `aws-external-anthropic:ProcessEnvironmentWork`, authorizes the whole cycle:

```text
GET  /v1/environments/{id}/work/poll
POST /v1/environments/{id}/work/{work_id}
POST /v1/environments/{id}/work/{work_id}/ack
POST /v1/environments/{id}/work/{work_id}/heartbeat
POST /v1/environments/{id}/work/{work_id}/stop
```

The consultancy can name the action in a policy of its own, or attach the `AnthropicSelfHostedEnvironmentAccess` managed policy, which already includes it. Either way, the grant belongs only on principals that run self-hosted environment workers. The daemon's role qualifies; the roles for the client portal and for engineers' laptops do not.